**MCP features that are still specified but scheduled to go**

Some features of the Model Context Protocol (MCP) are still in the specification even though their removal is already planned. For these, the specification gives two instructions: an implementation being newly built SHOULD NOT take the feature on, and one that already uses it SHOULD complete its migration ahead of the feature's earliest removal (when removal first becomes possible). The specification's name for this state is Deprecated.